`/mcp reconnect` takes a claude.ai connector's name without quotes and reconnects that connector in a running Claude Code session after you've authorized it:

```text
/mcp reconnect claude.ai Slack
```

You can type it at the Claude Code prompt, or send it from the Claude mobile app or the web over Remote Control. From mobile and web, it works when the session runs in an interactive terminal. The terminal says that Claude Code reconnected to `claude.ai Slack`, while the mobile app and the web reply with `Reconnected "claude.ai Slack".`